Claude on the web, Claude Desktop, and mobile browsers were the three places where a new Artifacts capability was arriving as of November 30, 2026, according to Anthropic's Claude changelog. It was going to some accounts on the Pro, Max, and Ultra plans. The capability was the beta named "Ask Claude from inside an artifact," in which a user types a change request within the artifact instead of in the chat.